**Design note: the tool schema as the extraction specification**

*Context.* A Python application calling the Claude API needs five numbers from an image of a nutrition label, delivered as a JSON object.

*Approach.* The Claude Cookbook's vision-with-tools recipe describes the desired output as the input of a custom tool. The image and a text prompt are sent along with the tool, and the extracted values come back in the `input` of Claude's `tool_use` content block, the part of the response that represents a tool call. The schema therefore sets out which fields the application is asking for.

*Structure.* A tool definition is a dictionary with three keys: `name`, `description` and `input_schema`. The schema has `"type": "object"`, a `properties` map giving every field a `type` and a `description`, and a `required` list of field names.

```python
nutrition_tool = {
    "name": "print_nutrition_info",
    "description": "Extracts nutrition information from an image of a nutrition label",
    "input_schema": {
        "type": "object",
        "properties": {
            "calories": {"type": "integer", "description": "The number of calories per serving"},
            "total_fat": {"type": "integer", "description": "The amount of total fat in grams per serving"},
            "cholesterol": {"type": "integer", "description": "The amount of cholesterol in milligrams per serving"},
            "total_carbs": {"type": "integer", "description": "The amount of total carbohydrates in grams per serving"},
            "protein": {"type": "integer", "description": "The amount of protein in grams per serving"},
        },
        "required": ["calories", "total_fat", "cholesterol", "total_carbs", "protein"],
    },
}
```

*Choices worth noting.* All five properties of `print_nutrition_info` are integers, and all five appear in `required`. Since an integer carries no unit, the descriptions supply it. Total fat, total carbohydrates and protein are in grams, cholesterol is in milligrams, calories are a plain number, and every value is per serving.